A phone alarm goes off each Monday at nine, reminding Ingrid, an office manager at a veterinary clinic, to ask Claude for the same weekly job she asked for last Monday. When she is out sick or busy at the front desk, the request never gets made.

Her alarm is standing in for a feature that already exists. Claude Cowork, the product for collaborating with Claude on shared workspaces and long-running tasks, lets users schedule recurring tasks. A job that repeats is exactly a recurring task, so Ingrid can schedule it in Cowork instead of relying on a reminder to type it again. The instructions are in the Claude Help Center under the title "Schedule recurring tasks in Claude Cowork."